Developers on a computer with the HIPAA settings example from the anthropics/claude-code repository find that Claude Code no longer loads their own skills, commands or agents, and that `/goal` doesn't run. `README-hipaa.md` asks administrators to tell developers about losses like these ahead of deploying the file. The missing customizations trace to `strictPluginOnlyCustomization`, and the unavailable `/goal` command traces to `allowManagedHooksOnly`.